**What protects consumer Claude data that leaves the EEA or UK**

Data from a Claude Free, Pro or Max account, including data from Claude Code used on that account, may be processed in more than one country, wherever Anthropic or its partners operate. For transfers that go outside the UK or the European Economic Area (EEA), Anthropic makes sure the data stays protected. The two safeguards it names for these international data transfers are Standard Contractual Clauses (SCCs) and adequacy decisions.